Five messages go out to be summarized, and three more join the conversation before the summary returns. The correct new history has four entries: the returned summary message first, followed by messages 6 to 8 in their original order. Only messages 1 to 5 are dropped, since they are the ones that the request contained. A Claude API application performs this replacement once the response shows `stop_reason` `"compaction"`, and the operation is known as the swap in background compaction, a beta feature.